One question in, one printed answer out: the smallest Claude API program in Go has a sending half and a reading half. In the Anthropic Go SDK, the sending half is built from `context.TODO()` and a parameter struct.

```go
params := anthropic.MessageNewParams{
	Model:     anthropic.ModelClaudeOpus5_6,
	MaxTokens: 1024,
	Messages: []anthropic.MessageParam{
		anthropic.NewUserMessage(anthropic.NewTextBlock("What is a quaternion?")),
	},
}
message, err := client.Messages.New(context.TODO(), params)
```

The reading half starts once `err` has been checked. It ranges over `message.Content`, asserts `block.AsAny().(anthropic.TextBlock)` on every block, and prints the `Text` field wherever that assertion succeeds. The method joining the two halves is `client.Messages.New`.